**Worked example: counting the Zoom Auto Dialer operations**

The Auto Dialer reference in the Zoom plugin for Claude reports 14 endpoint operations, 8 path templates and 3 tags for the Zoom Auto Dialer API. An operation is one HTTP method on one path, a path template is a path that may hold placeholders, and a tag is a subject grouping. The totals can be rebuilt one tag at a time, using the operation IDs that name each operation.

**Call History & Reporting** has 2 operations on 2 templates, one GET on each:

```
GET /dialer/call-history                      GetCallHistory
GET /dialer/call-histories/{callHistoryId}    GetCallDetailsbyCallID
```

Their summaries are Get Call History and Get Call History by ID. The first path is singular, and the path that takes an ID switches to the plural `call-histories`.

**Call List Management** has 5 operations on 2 templates. Two operations use `/dialer/call-lists`, and the other three act on a single call list:

```
GET    /dialer/call-lists/{callListId}    GetCallListbyID
PATCH  /dialer/call-lists/{callListId}    UpdateCallList
DELETE /dialer/call-lists/{callListId}    DeleteCallList
```

These three retrieve, update and delete the list respectively. After two tags, the running count stands at 7 operations on 4 templates.

**Prospect Management** has 7 operations, which use the remaining 4 templates.

Adding the tags gives 2 + 5 + 7 = 14 operations and 2 + 2 + 4 = 8 path templates, matching the reported coverage.